Dmitri maintains a repository in which his team has checked in its Claude Code permission rules, so that everyone shares them. After the team begins running sessions in a Claude Code self-hosted environment, a colleague forwards him an error that begins `The runner doesn't allow a setting in`. Dmitri wants to know where to start reading.

In a self-hosted environment, this message relates to two topics in the Claude Code documentation. One is the `--confine-repo-settings` flag. The other is repository-committed permission rules, meaning permission rules that are committed to the repository, as his team's are.

A second message, beginning `The runner can't read`, leads to the same pair of topics. For either wording, Dmitri reads about `--confine-repo-settings` and about repository-committed permission rules, then compares what he finds with his repository's settings.